**I assumed Claude Cowork could only draw on what the model already knows about case law. Can it use an authoritative research source?**

Yes, it can work directly with one. Add the CoCounsel Legal (Thomson Reuters) connector, which surfaces relevant case law and regulatory guidance from authoritative content so that every citation in your legal research memo is verifiable. A connector is what lets Claude use an outside tool, and you add one for each tool you want Claude to use. You control the permissions and access. With the connector in place, write "via Thomson Reuters" in your prompt to route the search there.